The activity timeline in a marketing campaign tool lists every approval twice. The developer merges the overall feed with each helper agent's own feed and removes duplicates by event ID, yet the pairs survive.

This follows from how Claude Managed Agents (beta, header `managed-agents-2026-04-01`) records responses in a multiagent session. A `user.tool_confirmation` or `user.custom_tool_result` that you post can appear on the primary thread (the session-level stream) and also on the subagent's session thread, and the two copies can carry different `id` values. Comparing `id` therefore treats one response as two.

To match the copies, compare `type` together with `tool_use_id` for a confirmation, or `type` together with `custom_tool_use_id` for a custom tool result. The field names vary by SDK: Java uses `toolUseId` and `customToolUseId`, PHP uses `toolUseID` and `customToolUseID`, and C# and Go use `ToolUseID` and `CustomToolUseID`.